**For TestDino's `create_session`, I was planning to pass tags as a comma-separated string like I do in most trackers. That's fine, isn't it?**

A comma-separated string is the wrong shape. The testdino-sessions skill in the TestDino plugin says that `tags` and `linkedIssues` must be JSON arrays for create and update operations. The rule applies to both `create_session`, which makes a new exploratory testing session, and `update_session`, which changes an existing one. Each tag goes in as an element of an array:

```json
{
  "tags": ["auth", "regression"]
}
```

The `linkedIssues` parameter has the same requirement and must also be sent as a JSON array.